# The homepage and its domain in Sign in with Claude

Sign in with Claude is a beta service that lets people sign in to your product through an OAuth app created in the Claude Console. Several of its publishing rules depend on one field, the app's homepage.

**Ownership.** An app can be published only with a homepage set, and that homepage must be on a domain of your own. An address on a hosting service's shared domain doesn't qualify. You also need the ability to edit the domain's DNS records, except when your organization has proven the domain before.

**Proof.** Control of the domain is shown with a DNS TXT record. The Console's **Prove your domain** step supplies the record. You add it where the domain's DNS is managed, click **Check**, and click **Continue** once the domain reads **Proven**. Because a DNS change can need up to 48 hours to take effect, the same step appears in the checklist on the app's page, where you can set the homepage and collect the record well ahead of publishing.

**Stability.** After the app is live, the homepage's hostname is expensive to touch. Adding, removing, or changing it, even by `www.` or another subdomain, limits sign-in to test users until Anthropic approves it, and restoring the old value doesn't lift the limit. A hostname that contains or imitates `claude` or `anthropic` has the same effect.

**Redirect URIs.** These are the addresses the browser returns to after sign-in. Register all of them, and finalize the hostname, before publishing. A URI added to a live app must be on a proven domain and returns the app to review, unless the domain rules exempt it.